The `agent_id` and `environment_id` outputs in an Anthropic Terraform provider (beta) configuration expose the two IDs that a Claude Managed Agents session needs. Each output reads the `id` of a resource, here an `anthropic_beta_agent` named `assistant` and an `anthropic_beta_environment` named `sandbox`:

```hcl
output "agent_id" {
  value = anthropic_beta_agent.assistant.id
}

output "environment_id" {
  value = anthropic_beta_environment.sandbox.id
}
```